Gathering the material for a Slack channel summary takes three tools, used one after another. Claude begins by getting the channel's ID through `slack_search_channels`, continues by reading recent messages with `slack_read_channel`, and finishes by opening threads that have replies with `slack_read_thread`. This sequence is laid out in the `summarize-channel` command of the partner-built Slack plugin, in Anthropic's GitHub repository anthropics/knowledge-work-plugins.